**Long build under `claude --bare` hit its timeout and just died. Shouldn't it have moved to the background?**

Not in bare mode. When a command reaches its timeout during a `--bare` session, Claude Code stops it and doesn't move it to the background.

This is part of a wider limit on background tasks. Claude can't start background commands or background subagents in bare mode, and the other features that the `CLAUDE_CODE_DISABLE_BACKGROUND_TASKS` variable turns off are disabled as well.

Your expectation may come from an earlier release: background tasks stayed available in `--bare` sessions before v2.1.286. If the job depends on background work, run it without `--bare`.